An investigation entry in `lessons.md`, the incident log of Anthropic's On-Call Kit, preserves the trail of a long or inconclusive investigation so that no future session re-walks the same dead ends. It opens with a heading and a step/result table in which each check is marked ✅ or ❌ with a link:

```
## {{date}} · Investigation: {{what}} · #{{tag}} · {{thread link}}
| step | result |
|---|---|
| {{check run}} | {{✅/❌ + link}} |
```

Four fields come after the table: Checked out on paper, Could not verify, Rabbit holes eliminated, and Confidence.